"Concrete rubric, not vibes" is an LLM-judge check in the audit checklist of the eval-audit-and-sweep skill, found in Anthropic's cwc-workshops GitHub repository. It tells Claude to read the prompt given to the model that grades the eval. A prompt like "Which response is better?" leaves the criteria to the judge's priors, the checklist says, and makes scores drift across judge versions. It regards a rubric listing specific, checkable properties as more stable and easier to calibrate.